Sixty-seven days was the average time organizations needed to contain an insider incident, despite having invested for years in dedicated insider risk programs. Jason Clinton, Anthropic's Deputy CISO, argues that AI agents execute too fast for a response counted in days, and writes that "67 days is the wrong unit of measurement entirely." The 67-day figure comes from the 2026 Cost of Insider Risks report by Ponemon Institute.